**How `*.rbi` and `*.rbs` files are verified in the Ruby SDK**

Verifying `*.rbs` files and verifying `*.rbi` files are separate jobs in anthropics/anthropic-sdk-ruby, and each goes to its own type checker. The `*.rbs` files are checked by steep, while the `*.rbi` files are checked by sorbet. CONTRIBUTING.md in that repository states that the Anthropic SDK for Ruby supports both of these checkers.